**Archive and delete as two endings for a Managed Agents session**

Archive is the non-destructive way to end a session in Claude Managed Agents (beta): new events can no longer be sent to it, and its history stays preserved. Delete is the destructive counterpart. It is permanent, and it removes three things: the session's record, its events and its associated sandbox. Pick delete only for a session whose history nobody needs. Both operations are unavailable while the session's status is `running`, and both can return a 400 error while a workflow run is open.